# Extension attrs compared with a bootstrap endpoint

The Claude Office add-in can receive per-user config in two ways, and the bootstrap guide in Anthropic's claude-for-msft-365-install plugin says to pick by what is being carried. Extension attrs are per-user attributes that reach the add-in as Entra token claims. A bootstrap endpoint is an HTTPS GET handler hosted by the admin: the add-in calls it at startup with the user's Entra token, and the per-user JSON it returns overrides manifest params and extension attrs for that user.

| | Extension attrs | Bootstrap endpoint |
|---|---|---|
| What the admin writes | `az rest PATCH` per user | An HTTPS service |
| What it carries | On Anthropic's app, only eight listed keys, as flat strings of at most 256 characters | Any JSON, including arrays, nested values and base64 |
| Good for | Token rotation, region override | `mcp_servers`, `skills`, anything structured |
| Refresh | Token cache, with a lag of about one hour | `bootstrap_expires_at`, controlled by the admin |
| Authentication | Passive, through Entra token claims | Active, because the endpoint validates the JWT |

The rows describe a trade between effort and capacity. Attrs require no hosted service, but a change waits on the token cache and values stay short and flat. An endpoint has to be built and has to check the JWT itself, and in return it sets its own refresh time and can push the structured config that flat strings cannot hold.

According to the guide, attrs are less work when the only thing that differs between users is `gateway_token`. An admin who wants a Linear MCP server for one team and a Jira one for another needs the endpoint.